Routing rules in Claude for Government determine the organization each person lands in, and a new person is unable to sign in until some rule places them; the setup wizard covers this on its Routing step. Someone whom no rule covers gets a page that says Almost there. A tenant administrator finds that attempt under Rejected sign-ins on Identity and access, and selecting Test in preview there reveals whether any rule matches the person.